Five extra seconds is how much a device adds to its wait between token requests when Zoom asks it to back off during device authorization; polling does not stop, it simply continues at the longer interval. The example in the Zoom plugin's OAuth flows guide (anthropics/knowledge-work-plugins) tracks the wait in milliseconds and applies the change shown below. The trigger, in Zoom's Device Authorization Flow, is the token endpoint returning the error `slow_down`.

```javascript
currentInterval += 5000;
setTimeout(poll, currentInterval);
```